A well-formed host can still be turned away when you save a Claude Tag Bundle credential. One cause is that no credential can reach it, as with a host that Anthropic owns. Another may sit in a different Bundle: a block entry for port 443 that overlaps the host or wildcard, even for just some methods or paths. The Claude Tag API, in beta and open only to Claude Enterprise organizations, refuses such an `allowed_hosts` entry in both situations.